For building a Model Context Protocol (MCP) server that integrates an external API or service, Anthropic publishes a skill that guides Claude through the work. It covers both Python, with FastMCP, and Node/TypeScript, with the MCP SDK, and it aims at high-quality servers whose well-designed tools let LLMs interact with those services. The skill is named mcp-builder and is found in the anthropics/skills repository on GitHub, at the path `skills/mcp-builder/SKILL.md`.